**Handling a plugin's tokens securely**

Keeping a secret out of a Claude Code plugin's configuration starts with a placeholder: the header names an environment variable, and the token lives in that variable, not in a file.

```json
"Authorization": "Bearer ${API_TOKEN}"
```

The README then lists the variables that users must set. Traffic always goes over HTTPS or WSS, tokens get rotated, and OAuth takes over authentication wherever a service offers it. These recommendations make up the "DO" half of the Security Best Practices in plugin-dev's authentication reference for MCP (Model Context Protocol) servers.